Web search and code execution are server-side tools, and needing them is one reason to move a task off Apple's on-device model. Larger context and frontier reasoning are the other two. Light jobs can stay on the device, where the model is quick, private and usable offline. Mixing the two costs little code, because both run in a `LanguageModelSession` and only `model:` changes. The Claude side comes from `ClaudeLanguageModel` in the beta Swift package Claude for Foundation Models.

```swift
let session = LanguageModelSession(
  model: ClaudeLanguageModel(name: .opus5_5, auth: .appAttest(clientID: "clid_..."))
)
let response = try await session.respond(to: "Plan a 4-day trip to Buenos Aires.")
```